The ALL Accor plugin for Claude, according to its Claude marketplace listing, lets users discover, compare and book a room for their stay across Accor's portfolio. The listing puts that portfolio at 5,700+ Accor hotels and residences located in 110+ countries. It describes the range of these properties as running "from smart economy to exceptional luxury".